Marek, a security engineer, is puzzled by something a developer told him: one of her Claude Code cloud sessions sent a message into another of her sessions, even though the receiving session requires a trusted device. A cloud session has no device at all, so he wonders what was checked.

The Compliance API records this case as `ccr_cross_session_message_accepted` in `GET /v1/compliance/activities`. The activity means a message from one of a user's Claude Code cloud sessions was accepted into another session belonging to the same user, where that second session requires a trusted device. Since the sending cloud session has no device to verify, the server checked instead that the sending session also requires a trusted device. Marek lists these events like this:

```
GET /v1/compliance/activities?activity_types[]=ccr_cross_session_message_accepted
```